**My understanding is that Zingage tested both Sonnet and Opus and came out favoring Sonnet for most of its work. Correct?**

Correct. According to Anthropic's case study, Zingage, an AI agent platform for home-based care, evaluated both Claude Sonnet 4.5 and Claude Opus 4.5. It found that Sonnet 4.5 offered the best balance of three factors, namely cost, quality, and latency. The finding applies to the majority of Zingage's workflows, not necessarily all of them, and it is Zingage's own judgment about those two model versions on its home care coordination work.